Four calls make up the minimal launch of a Claude Managed Agent, according to Anthropic's launch-your-agent skill. For someone working in Claude Code, the document covering that launch also mentions the `/claude-api managed-agents-onboard` command. That document is the Claude Managed Agents Quickstart, as summarized in the reference list of the skill's `examples-bank.md` file.